PDF Viewer is a connector listed in the Claude marketplace on claude.com. Its listing calls it a "Demo interactive PDF viewer", and its job is to render PDF documents. The connector does not open PDFs from any address. It renders them only from a limited set of allowed URLs, with arxiv.org given as an example, and the listing says this restriction exists for security reasons.